An invoice for a crossword-clue generator arrived without the line its developer expected. She had let Claude reason before proposing each clue, and she was looking for a separate reasoning fee and another fee for the short recap of that reasoning her editors read.

Neither fee exists. On Claude Platform the feature is called thinking, and it has no price of its own. Every token Claude spends thinking is charged as an output token at the model's usual output rate, and that holds whether or not the response shows the thinking. For Claude Opus 5.5, at $20 per million output tokens, 1,000 thinking tokens cost $0.02, the same as 1,000 tokens of clues. Writing the summary of the thinking is free. Her cost model therefore needs no new rate, only a larger output-token estimate per clue.